A new father is trying to make dinner with one hand while holding a baby. He keeps losing his place in the recipe and once forgot that a burner was still on. He wonders whether any kitchen gadget can talk him through a meal as he cooks it.

Gambit Robotics builds that kind of device. According to Anthropic's case study "Gambit Robotics builds a real-time sous-chef with Claude," the company uses Claude to power an AI kitchen device that guides home cooks through any recipe in real time. It combines a camera, thermal sensors and voice to deliver step-by-step coaching while people cook. The case study names the problems it targets: recipes are hard to follow with busy hands, timing several dishes takes coordination, and distraction can lead to a burned dinner or a burner left on.